Clay holds quarterly reviews where prototypes are considered and can enter the formal roadmap, according to "The Claude Code guide for startups" (August 20, 2026). The guide says this is how a member of Clay's go-to-market team built an autonomous agent that tests lead-capture forms. The agent visits websites, fills out the forms, times how long the response takes, rates the experience and generates a performance report.